# Choosing an authorization flow for an MCP integration

Two questions settle how a client should authenticate to a Model Context Protocol (MCP) server: whether a person is involved, and which credential format to use if not.

**Is there a human user who should explicitly authorize access?**

If so, use the standard MCP authorization flow. That flow is interactive by design: the user sees a browser window, signs in and grants permission. The same design makes it unworkable when no user is there to do those things.

If not, use the OAuth Client Credentials extension (`io.modelcontextprotocol/oauth-client-credentials`). It brings the OAuth 2.0 client credentials flow of RFC 6749, section 4.4 to MCP, so that automated systems reach MCP servers machine to machine, without a user approving the connection. These workloads fit it:

| Workload | What it does with MCP |
|---|---|
| Background service | Calls MCP tools on a schedule or in response to events, with no user present |
| CI/CD pipeline | Invokes MCP servers during automated build, test or deployment workflows |
| Server-to-server integration | Connects two backend systems with no end user involved |
| Daemon process or long-running worker | Needs persistent access to MCP resources |

**Which credential format?**

The extension accepts either a JWT Bearer Assertion, which is a token the client signs to prove its identity, or a `client_id` with a `client_secret`. Pick the JWT assertion when possible. It is the recommended format because it is short-lived and the signing key does not have to be transmitted. The client secret format is available for simpler deployments.

A nightly job that calls MCP tools therefore points to the extension, preferably with a JWT assertion, while an integration in which a person should consent to access points to the standard flow.